The `comments` skill in Anthropic's regulatory-legal plugin (claude-for-legal repository) names three things it does not do. It does not draft the comment letter, which is a separate attorney task. It does not make the filing decision: it tracks the decision, and the attorney makes it. It also does not monitor post-comment activity. Once a decision is filed, the tracker's job is done and the rulemaking is followed with another command:

```
/regulatory-legal:reg-feed-watcher
```